**`seat_tier_mappings_removed` on `org_idp_connection_deleted`**

`seat_tier_mappings_removed` is an optional array of objects carried by the `org_idp_connection_deleted` activity, which the Claude Compliance API returns from GET `/v1/compliance/activities`. It lists the group-to-seat-tier mappings that were removed with the identity provider connection. Each entry has four fields: the string `idp_group_name`, the string `seat_tier` (the seat tier that members of the group were given), the optional string-or-null `organization_uuid`, and the string `organization_id`.